**Q: I keep a list of the RFPs we passed on and why. Is that worth the trouble?**

It is, by the account of the go/no-go reference in the grant-rfp-writer skill of Anthropic's Small Business plugin. It says to record every no-bid, meaning a decision not to respond, in the pipeline with its reason. Solicitations recur, and next year the decision takes ninety seconds instead of an evening.

The reference also says to revisit a no-bid when its reason changes, for example when past performance grows, certifications are issued or bonding capacity rises. Reviewed once a year, a no-bid list turns into a target list, which the reference calls the most useful thing the skill produces over time.